A session in Claude Managed Agents (beta) is the object you create for each run of an agent. Three settings are never placed on it: `model`, `system`, and `tools`. All three live on the agent, the persistent config that you create one time and afterwards reference by ID. When reviewing Managed Agents code, look for those fields in the agent's definition and not in the code that starts a session.